**Connector tool controls and Claude Desktop sessions**

Connector tool controls are an organization's means of blocking the tools that a claude.ai connector provides. In Claude Desktop, an administrator uses them for two kinds of Claude Code session: local sessions, which run on the user's machine, and SSH sessions, which run on a remote machine while the desktop app serves as the interface.